**The URL ending in `claude-models-on-google-cloud-anthropic-managed-iam-permissions`**

Opening https://platform.claude.com/docs/en/api/claude-models-on-google-cloud-anthropic-managed-iam-permissions brings up the reference for access control on Claude Models on Google Cloud (Anthropic managed), the offering where Anthropic runs the Claude API for a Google Cloud project. A developer consults it to look up which IAM (Identity and Access Management) permissions and roles apply. The roles that grant access to this offering are `roles/claude.admin`, `roles/claude.user`, and `roles/claude.viewer`. The other offering, Claude Models on Google Cloud (Google managed), is granted separately through Agent Platform IAM roles.